Pressing Ctrl+Alt+C on a Windows computer, or Ctrl+Option+C on a Mac, opens Anthropic's spreadsheet assistant, Claude in Excel. The two combinations differ only in the middle key, which is Alt for Windows users and Option for Mac users. Anyone who doesn't have it yet gets it from Microsoft AppSource, which is where the installation comes from.